On marathon day, a race-results app requests a congratulatory message from Claude for every finisher. Each asynchronous call has a slow file write chained on with `thenApply`. When runners cross the line in a pack, the loop that sends these supposedly non-blocking requests begins to stall.

The explanation lies in the completion executor, which every Anthropic Java SDK client has. It starts async requests, processes their responses, and runs callbacks such as the `thenApply` step when a call completes. By default it has up to 64 threads. Blocking callbacks can occupy all 64, and work then runs on whichever thread submits it. That may block the thread that made the call or one of the HTTP client's threads.

For callbacks that block, the latest version of the SDK accepts a custom executor through the `completionExecutor` builder method.